**Worked example: tracing a retried request through two middleware in the Anthropic Python SDK**

Take a Python client with a logging middleware, and one request that adds a timing middleware. Middleware is code that the Anthropic SDK runs around its HTTP client.

```python
import time
from anthropic import Anthropic

def logging_middleware(request, call_next):
    print("log: out")
    response = call_next(request)
    print("log: back")
    return response

def timing_middleware(request, call_next):
    start = time.perf_counter()
    response = call_next(request)
    print(f"time: {time.perf_counter() - start:.2f}s")
    return response

client = Anthropic(middleware=[logging_middleware])

message = client.with_middleware(timing_middleware).messages.create(
    model="claude-opus-5-6",
    max_tokens=1024,
    messages=[{"role": "user", "content": "Hello, Claude"}],
)
```

**Step 1: work out the chain.** `with_middleware()` returns a copy of the client in which the client's middleware comes first and the added middleware comes last. Logging is therefore in position A and timing in position B. The original `client` is unchanged, so its other requests run logging alone.

**Step 2: follow one attempt.** The request goes from the SDK to A, from A to B, and from B to the HTTP client. The response retraces that path: B receives it first, then A, then the SDK. The printed order is `log: out`, the timing line, `log: back`.

**Step 3: add a retry.** Suppose that the first attempt receives a response, the SDK retries automatically, and the second attempt succeeds. The retry passes through both middleware again, so the three lines print twice, for six lines in total. Each timing line describes one attempt and not the whole API call.

**Step 4: find the return point.** `message` is assigned once, because the SDK hands the result to the calling code only after the last attempt.

Had the request needed two extra middleware, they would be passed as separate arguments: `with_middleware(first, second)`.